Four questions help explain generative AI behavior: where do its answers come from, what does it know and why can it be confidently wrong, what is it attending to at this moment, and how much control do instructions provide? The matching properties are called Next Token Prediction, Knowledge, Working Memory and Steerability. Each one is a continuum with capability at one end and limitation at the other. These four properties form the structure of "AI capabilities and limitations", a Claude Academy course.